Prose that reads in short, clipped pieces can be the product of obedience to the prompt. When instructions set a strict maximum on how long a sentence may be, a model that sticks closely to style rules can end up writing choppily. Claude Fable 5.2 is such a model. If its output has this quality after you carry a prompt over from an earlier model, review the prompt for a hard limit on sentence length.